**Q: Metrics for incident response and post-quantum progress?**

Michael Moore of Anthropic gives one for each in the December 18, 2026 article "Seven security projects for defenders to start now." Incident response is tracked by the time from first alert to containment, taken from your team's last real incident or live exercise. Progress on post-quantum cryptography (PQC) is tracked by the share of your systems covered by a cryptographic inventory, which is a record of where the organization uses cryptography across applications, infrastructure, and suppliers. Moore treats that inventory as the start of a PQC migration.